The `api_url` of a registry query in Anthropic's Clinical Trial Forecast skill is fetched with `web_fetch` and requests very little: only NCT ids (`fields=NCTId`), at most as many as the group keeps (`pageSize`), and the total (`countTotal=true`). The JSON answer contains `studies[].protocolSection.identificationModule.nctId` and `totalCount`. The skill says that one page is enough and that `nextPageToken` should not be followed, because the run keeps at most that many ids per group.